Month-end close at a publishing house needs a Python script that prints December's Claude spending per cost code, including labeled chats and sessions outside claude.ai projects.

The Usage and Cost Analytics API covers this with chat and session tags, in beta for eligible Claude Enterprise organizations. Set `ANTHROPIC_API_KEY` to the Analytics API key and use the Python SDK:

```python
client = anthropic.Anthropic()

rows = client.beta.organization.analytics.cost.list(
    starting_at="2026-12-01T00:00:00Z",
    ending_at="2027-01-01T00:00:00Z",
    group_by=["tags.claude_apps[cost_code]"],
    limit=1000,
)

for row in rows:
    tags = row.group.tags or {}
    cost_code = tags.get("claude_apps", {}).get("cost_code")
    print(f"{cost_code}: {row.cost.amount} cents")
```

The range runs from December 1 to January 1. Each row's tag value is nested under `claude_apps` in `row.group.tags`, and its cost, in cents, is `row.cost.amount`. Replace `cost_code` with the organization's own tag key in both places.